Not everyone who applies the Enterprise Frontier Safeguards (EFS) Terraform file for Amazon S3 presses "Test setup" afterwards. A customer whose Anthropic organization ID came from another company leaves registration and testing to that company, and turns to it wherever the Claude Console or Anthropic would normally be the contact. Before applying, the customer shares the AWS account ID, region and bucket name, then uses exactly that name. After applying, it reports that the work is done. The customer's user profile ID also comes from the company and goes into `user_profile_id`, which a company applying on its customer's behalf passes too.